**OAuth MCP server behind a gateway that demands an API key**

*Our MCP server uses OAuth, but a proxy in front rejects anything lacking `X-API-Key`. Claude Code sign-in fails. Fix?*

You need Claude Code v2.1.299 or later. Configure the header under the name the proxy reads, using `--header`, the `headers` field, or a `headersHelper` command. When managed MCP or a plugin supplies the server, ask your administrator or the plugin's author to add it. Then sign in from your shell:

```bash
claude mcp login <name>
```

Don't include `Authorization` among the configured headers. Claude Code would take that header as the server's credential and wouldn't fall back to OAuth for that server.